**Briefing: what the riv2025 build plan template asks of frontend authors**

**Background.** `prompts/BUILD_PLAN_TEMPLATE.md` belongs to anthropics/riv2025-long-horizon-coding-agent-demo, which was built for AWS re:Invent 2025 and is archived and no longer maintained. Claude reads the template while helping a user create a new project's `BUILD_PLAN.md`, and the template pairs fill-in guidance with CI/CD compatibility notes.

**Pages.** The `pages_and_interfaces` element should describe every page or view in the application. For each, the author gives the layout structure (header, sidebar, main content areas), the components and their behavior, user interactions such as click, drag and keyboard shortcuts, and the empty, loading and error states. According to the template, the demo's agent builds exactly what is described, and "Vague descriptions produce vague UIs."

**Visual design.** The `aesthetic_guidelines` element defines the design system: color palette, typography, spacing scale, border radii and shadows, component styling, animation and transitions, icon style, and accessibility requirements such as contrast ratios, keyboard navigation and ARIA. The template advises giving hex values and pixel sizes, on the grounds that the agent follows exact specifications better than vague descriptions like "modern" or "clean".

**Deployment.** The frontend is published by the workflow `deploy-preview.yml`, which deploys to S3 + CloudFront. It looks for a `dist/` folder from the frontend build, and a project whose output differs has to update the find pattern in that workflow. Backend resources are handled separately by `deploy-infrastructure.yml`, which runs `cdk deploy`.